A game studio developer tuning Claude-written dialogue for shopkeeper characters keeps an experiment diary, adding a paragraph per attempt. By round ten it has early entries declaring winners that were later beaten, and teammates quote the wrong one.

The `/claude-api hillclimb` workflow, where a Claude app is changed and re-scored on a fixed eval each round, handles its summary file another way. After each round is scored, `narrative.md` is overwritten wholesale. It is a snapshot of the story so far, not an append-only log, so the paragraph naming the winning variant reflects the current standing. The current status table, with one row per round, is kept above that summary paragraph. For the dialogue project, the file after round ten would hold the up-to-date table on top and one freshly written paragraph beneath it explaining which variant leads and which changes put it there.